**Getting Linear set up in Claude Tag**

An admin who already has a Linear API key for Claude and wants Claude filing tickets from threads needs to save that key in a connector. The path starts in Organization settings, goes to Claude Tag, and ends at the Claude's connectors tab. There the admin clicks **Add**, picks **Linear**, completes the connect form, and saves with **Connect**. A first Linear credential saved this way is immediately on in all workspaces and channels.